Hana maintains an open-source library for Model Context Protocol (MCP) clients that connect over HTTP. She is writing the function that decides which permissions to ask for after a server rejects a request, and a contributor asks whether it must also apply the rules for choosing permissions at first sign-in.

It is allowed to but does not have to. In the step-up authorization flow of the MCP authorization specification (version 2026-07-28), a client requests a new access token with more scopes after a scope error. The scope set is the union of the scopes the client previously requested and the scopes in the current challenge. Beyond that, clients MAY also consult the specification's Scope Selection Strategy, which offers guidance on initial scope selection. Because the keyword is MAY, Hana implements the union as the core of her function and treats the Scope Selection Strategy as optional extra guidance.